# Decision guide: deploying the chat-sdk Managed Agents quickstart

This guide covers moving the Chat SDK × Claude Managed Agents research analyst (`managed-agents/chat-sdk` in anthropics/claude-quickstarts) off a local machine.

**Has the demo `getUser` been replaced?** The `getUser` function in `src/bot.ts` is the app's auth boundary, and the demo version trusts every caller. For that reason `HOST`, the bind address, defaults to the loopback address `127.0.0.1`.

- If it has not been replaced, leave `HOST` alone, and keep platform-level access protection on any deploy that ships in this state.
- If it now performs your real session lookup, `HOST` can be set to `0.0.0.0`.

The section "getUser is the security boundary" in `skill.md` covers this point.

**Can the host run one long-lived process?** If so, run `npm start` with `HOST=0.0.0.0`. Streams are held as long as a turn needs. The server listens on `PORT`, which defaults to `3000` and also serves the chat UI.

**Is the target another platform?** The `/api` routes form one platform-neutral Hono app in `src/app.ts`, so any host for a Hono app qualifies. Mount `deployedApi()` and serve the page statically. Check time limits first: duration rather than runtime is the binding constraint, since `/api/chat` stays open for the whole turn and serverless caps are often seconds.

**Is the target Vercel?** The Vercel Services guide (vercel.com/kb/guide/claude-managed-agents-vercel-services) works through the deploy end to end. It covers the page and the API as two services in one project, `vercel.json` rewrites for `/api/*`, the function max duration that a held response needs, and the `server.ts` and Vite config that the quickstart repo does not ship.